**`user.custom_tool_result` event (Claude Managed Agents)**

`user.custom_tool_result` carries the output of a custom tool, one that the client runs itself, back to a Claude Managed Agents session. It has `custom_tool_use_id`, a `content` list of text and an `is_error` flag. The Python reference tool loop (3.11+, `anthropic` 2.19.0+, beta sessions API) reports exceptions as error text and replaces empty output with "(no output)". Here `call_tool` is your own async function.

```python
is_error = False
try:
    text = await call_tool(call.name, call.input)
except Exception as error:
    text, is_error = f"Tool failed: {error}", True
await sessions.events.send(session.id, events=[{
    "type": "user.custom_tool_result",
    "custom_tool_use_id": call.id,
    "content": [{"type": "text", "text": text or "(no output)"}],
    "is_error": is_error,
}])
```